The remote media rendering pattern in the partner-built Zoom plugin (anthropics/knowledge-work-plugins) describes when a Flutter Zoom Video SDK app draws participants. On session join, the app fetches the current users and renders the local preview along with the remote tiles. Later, when `onUserJoin` or `onUserLeave` fires, it refreshes the participant list and rerenders.